A nightly job that tracks flower wholesale prices for florists keeps only Claude's final summary. Its developer wrote a function to strip the unused search blocks from each Messages API response and would like to delete it.

The web search tool can do the stripping from version `web_search_20260318` onward:

```json
{
  "tools": [
    {
      "type": "web_search_20260318",
      "name": "web_search",
      "response_inclusion": "excluded"
    }
  ]
}
```

With `"excluded"`, the response omits the nested pairs of `server_tool_use` and result blocks that a completed code execution call consumed. Such calls come from dynamic filtering, where Claude filters search results with code. The setting suits agentic workflows that have no need for raw search content.

Token usage stays the same, since Claude reads the code's output rather than those blocks. Results from direct calls and from paused code execution calls are still returned in full.